**Looking up a single storage bucket registered in a Claude API organization**

When you already know the ID of one External Storage and want its record, send a GET request that places the ID at the end of the path. An External Storage is a bucket in your organization's own cloud account that receives inference data from the Workspaces it is attached to. The request covers exactly one such bucket within the organization:

```
GET /v1/organizations/external_storage/{external_storage_id}
```

This beta Claude API operation is called Get External Storage.